`budget_tokens`, sent inside `thinking` together with `"type": "enabled"`, turns on extended thinking in Claude's Messages API: Claude reasons against that token budget before it starts its answer. Only select models support it. Each supported pairing of model and platform carries one of two statuses, available or deprecated. On the Claude API, for instance, Claude Haiku 4.5 is available and Claude Sonnet 4.6 is deprecated. The feature as a whole is legacy, and Claude 4.7 and later models reject it with a 400 error. Adaptive thinking is the recommended alternative.